A data governance lead at a furniture manufacturer has been sorting a spreadsheet by hand to learn what kinds of company information employees paste into Claude, and she would rather ask that question in plain English. Eon's integration with the Claude Compliance API fits this goal. Eon provides AI governance for Claude through automated data classification and natural-language security queries, which helps enterprises keep visibility and control over sensitive data shared with AI tools.

The Compliance API gives security platforms access to Claude data. On her Claude Enterprise plan, that includes chats, uploaded files, and projects. The organization's Primary Owner, and nobody else, enables the API under Organization settings > API. An access key is then created on the same page, and the organization is connected to Eon. For Claude Platform customers, the API offers activity events but no prompts or model responses.